**Syntax errors and top-level throws in a Claude Code mod**

If a mod's hooks module has a syntax error or its top-level code throws, Claude Code can't load it, skips it and lets the session continue. It writes one line stating the reason, and for a syntax error that reason points to the file and line to repair. Find it in the transcript of an interactive `--plugin-dir` session, on stderr for `claude -p` with `--plugin-dir` in the default text output format, or in the debug log (`claude --debug`) for a marketplace install. The line is the mod's name followed by `hooks module did not load:`.